**The beta user profiles resource in Java SDK 3.18.0**

The beta user profiles resource of the Anthropic Java SDK changed in version 3.18.0 (2026-12-07). It stopped sending a beta value by default, and its fields became those of the generally available resource with one addition, `policy_attestations`. It kept the enrollment URL method. A caller who passes `user-profiles-2026-08-18` or `user-profiles-2026-09-04` receives that older format, and the SDK's types for the resource do not describe it.